**How to take a new GoHighLevel agent from creation to launch**

AI Agents for GoHighLevel, a MakeBox plugin in the Claude plugin marketplace, lets users write instructions for their GoHighLevel AI agents, check the agents' real answers, and turn an agent on only once the user has said yes. Four of its skills can be used in the following order to launch a new agent.

**Step 1: Create the agent.** Use `create-ai-agent`. It can build a Conversation AI bot for SMS, web chat, WhatsApp, Instagram, Facebook or email, a Voice AI phone agent, or an Agent Studio agent. Whichever type is chosen, the new agent always starts switched off or in suggestion mode.

**Step 2: Write its instructions.** The instructions are the agent's prompt. The `write-agent-instructions` skill writes, improves or changes them for a business's AI chat bot, SMS bot, phone agent or AI receptionist.

**Step 3: Test it before launch.** Run `review-agent-answers` with sample questions. The same skill also examines how an agent really answers customers, picking out wrong, invented or unhelpful answers and identifying their cause.

**Step 4: Switch it on.** The `switch-agent-mode` skill moves an agent to on, off or suggestion mode, after a check that the agent is ready to talk to customers. Requests such as turn on, activate, launch, go live, publish, pause or stop belong to this skill. The agent goes on only after the user's yes.